A parser that processes sessions run on users' machines should expect entries that stand for missing material instead of holding real conversation content. Omitted binary content is represented by a placeholder `text` block, and the system prompt is replaced by a marker message. The parser should also not look for citation metadata on `text` blocks, because it is excluded. All three behaviors apply to local session transcripts returned by Anthropic's Compliance API.